**Checking whether a Claude feature works through a Google Cloud project**

A developer who needs a particular feature on Anthropic's own Claude API offering for Google Cloud projects has two things to confirm. Model support is stated on each feature's page, under **Availability**. Platform support is listed under the Messages API, Claude Managed Agents, Claude Code, or administration and compliance, with unsupported features listed separately. When none of those lists mentions the feature, the developer's Anthropic account representative is the person to ask. These four areas make up the feature support of Claude Models on Google Cloud (Anthropic managed).